Running an agent's tools on one's own infrastructure, with the sandbox filesystem kept there as well, is possible in Claude Managed Agents. The arrangement has one limit worth knowing: the contents of attached memory stores are still stored by Anthropic, and what reaches the customer's environment is a copy provided for the session. The feature that keeps tool execution and the filesystem under customer control is the self-hosted sandbox.